Infor Industry AI for Claude is a plugin listed in the Claude marketplace at claude.com/marketplace/plugins/infor-industry-ai-for-claude. Its intended users are three groups who work in Infor M3: buyers, production planners and customer service reps. The plugin has one stated prerequisite, the M3 connector, which the listing also identifies as M3 BE MCP.